**Any gotchas with refusal fallbacks that are specific to `claude-sonnet-5-5`? We use C#.**

There are two. The first concerns the array form of the server-side `Fallbacks` parameter, where you name the model that takes over after a decline. For `claude-sonnet-5-5` it may name only `claude-sonnet-5`:

```csharp
Model = "claude-sonnet-5-5",
Fallbacks = new([new("claude-sonnet-5")]),
Betas = ["server-side-fallback-2026-07-01"],
```

That goes on `client.Beta.Messages` and is a beta documented only for the Claude API and Claude Models on Google Cloud (Anthropic managed).

The second concerns `BetaRefusalFallbackHandler`, which the Anthropic C# SDK provides for other platforms and which is set in the client's `Handlers`. A `claude-sonnet-5-5` request that sends `between_tools` can't use it.